**Our company already has a commitment with Anthropic. If we wanted Factory, could that count toward it, or would it be a totally separate purchase?**

It can count. Factory, the autonomous software engineering platform powered by Claude, is available to buy through the Claude Marketplace, and an organization that has an existing Anthropic commitment can apply that commitment to the purchase of Factory. To get started, the Factory listing on the Claude Marketplace has a "Request to buy" option, and it invites buyers to contact the team to find the right path for their organization.